# Comparing `static_bearer` and `mcp_oauth` in `anthropic_beta_vault_credentials`

The Anthropic Terraform provider, which is in public beta, includes a data source called `anthropic_beta_vault_credentials`. It lists the credentials in a vault, and each returned item describes its authentication configuration in a read-only `auth` object. Two of the nested schemas under `auth`, `static_bearer` and `mcp_oauth`, both name the MCP server that a credential authenticates against. They differ in how much else they report.

| Nested schema | Read-only attributes |
|---|---|
| `items.auth.static_bearer` | `mcp_server_url` |
| `items.auth.mcp_oauth` | `expires_at`, `mcp_server_url`, `refresh` |

For `static_bearer`, the list stops at one entry. Its `mcp_server_url` is a String marked Sensitive, and it holds the URL of the MCP server that the credential authenticates against. The attribute of the same name under `mcp_oauth` has the same type, the same Sensitive marking and the same meaning.

The OAuth schema goes further. Its `expires_at` gives the expiry time of the access token in RFC 3339 format and is absent if the expiry isn't known. Its `refresh` object holds the refresh token configuration, if the credential supports token refresh, with the attributes `client_id`, `resource`, `scope`, `token_endpoint` and `token_endpoint_auth`.

At the deepest level, `items.auth.mcp_oauth.refresh.token_endpoint_auth` contains three nested schemas: `client_secret_basic`, `client_secret_post` and `none`. The provider's schema documentation gives each of the three a heading but lists no attributes beneath any of them. So while `static_bearer` has a single documented field, these three have zero.